Sorting a backlog of jobs for Claude Fable 5.2 by their character makes the effort choice easier. A research assignment, a hard coding problem, an agentic task, or a long run that nobody is watching calls for `high`. A chat session, coding side by side with a person, or ordinary knowledge work fits `medium`. Brief exchanges, tasks with a clear specification, and large volumes of requests go to `low`. All three are values of effort, the setting behind the model's thinking, tool calls, turn duration, and token use.